**Claude Tag requests with no verifiable end condition**

In Claude Tag, which is Claude in Slack, an end condition is the stated point at which a task counts as done. Some requests have no condition that anyone could verify. Nobody can close the thread for such a request, neither Claude nor the person who asked, since a thread closes only when someone can confirm the work is complete. The remedy is to reframe the request as a question instead of a task.